**Q: I've been using `capabilities.code_execution` in Anthropic's Terraform provider to decide if a model has the code execution tool. Correct field?**

It is the wrong field for that question. In the `anthropic_models` data source of the Anthropic Terraform provider, support for the code execution tool itself is reported in `server_tools.code_execution`, under `capabilities`.

The attribute you have been reading, `capabilities.code_execution`, answers something narrower: whether code that the model runs in the code execution tool can call the request's other tools. That ability is what programmatic tool calling uses, along with dynamic filtering for web search and web fetch. Read `server_tools.code_execution` to learn whether the tool is supported, and `capabilities.code_execution` to learn whether code inside it can reach other tools.